Anthropic's Enterprise AI Transformation Guide for Life Sciences asks leaders to understand both sides of AI adoption. On the opportunity side, the guide cites productivity gains of 20 to 30 percent and large reductions in documentation time. On the challenge side, it names upfront investment, regulatory complexity, data integration hurdles, and the need to keep scientific judgment at the center of every result.